**I didn't touch any skill files, but Terraform wants to publish a new skill version. Why?**

Check the plan for a "Skill changed outside Terraform" warning. The Anthropic Terraform provider shows it when someone published a version of your `anthropic_skill` without going through Terraform. The plan can't show what changed in the skill's files.

Terraform responds by proposing to publish the files declared in your configuration as a new version, and the next apply does that. Agents that list the skill without a `version` use the latest version, so they then get your declared files. If the outside edit is worth keeping, add it to your declared files before you apply.